A flashcard app turns students' lecture notes into quiz cards with Claude Haiku 4.5, and its solo developer wants to set a subscription price that covers usage. On the Claude API, Claude Haiku 4.5 costs $1 / MTok for base input and $5 / MTok for output, in USD, where MTok is a million tokens. A semester with 30 million uncached input tokens and 6 million output tokens costs $30 plus $30, or $60.

The prompt cache has its own rates if the card-writing instructions are stored as a prompt prefix. Writing to the 5-minute cache costs $1.25 / MTok and writing to the 1-hour cache costs $2 / MTok. A cache hit, which reads the prefix and refreshes it, costs $0.10 / MTok on Claude Haiku 4.5.